A user's email address, the user who started a session, and the session's project ID cannot be read from a remote transcript response. For a Claude Enterprise export, take `user.email_address`, `started_by_user`, and `claude_project_id` from `GET /v1/compliance/apps/sessions/remote`, the Compliance API's list endpoint. The transcript response does include session details beside `data` and `next_page`, and its `scheduled_task_id` is identical on both endpoints, yet those three fields stay `null` in that object, which is named `session`.